To follow client alerts from many law firms through RSS, one option allows custom feeds by topic and jurisdiction once a free account is created, and another requires no login and offers several topic feeds with wider, noisier coverage. The customizable one is Lexology, owned by LBR, at `https://www.lexology.com/account/rss`. The open one is JD Supra, at `https://www.jdsupra.com/legal-news/rss-law-feeds.aspx`. This comparison is made in the source catalog for reg-feed-watcher, a skill in Anthropic's claude-for-legal regulatory-legal plugin, which classes both as secondary sources and therefore as leads.